**Viewing an organization's Claude Tag Bundles**

An organization reviewing its Bundles, the Claude Tag objects that can grant Plugins, repositories, credentials and domains, receives them with the most recently created at the top, ordered on `created_at`. Any Bundle that Claude Tag maintains for its own use is absent from that view. The beta Claude Tag API serves the list through List Bundles:

```
GET /v1/organizations/claude_tag/bundles
```